**Beta user profiles in Anthropic TypeScript SDK 1.18.0**

The beta user profiles resource was reshaped in version 1.18.0 (2026-12-07) of the Anthropic TypeScript SDK. It stopped sending a beta value by default, and its fields became those of the generally available resource plus `policy_attestations`. The enrollment URL method stayed. New in the release were `programs`, `enforcement_status`, `enforcement_actions`, a filter on enforcement status for listing, and three eligibility list methods: list, retrieve and download.